Distribution Design is the first of three groups in the best practices summary of `marketplace-considerations.md`, a reference in the plugin-dev plugin's command-development skill (repository anthropics/claude-plugins-official). The group applies to Claude Code slash commands distributed through marketplaces and contains five principles, listed in this order: Universal, Self-contained, Graceful, Forgiving and Helpful.